**Editing a Smartsheet sheet's rows and columns through Claude**

Changing what a Smartsheet sheet holds, or how its columns are arranged, comes down to seven tools that Claude can use. Three of them work on rows:

```
add_rows
update_rows
delete_rows
```

Four more work on columns:

```
get_columns
add_columns
update_column
delete_column
```

Both groups cover adding, updating and deleting, and the column group also has a tool for getting columns. They are supplied by the Smartsheet connector listed in the Claude marketplace.